Missing wrap-up summaries, plainer status reports and a somewhat more colloquial voice can all appear after an upgrade. They are not faults in your integration; they match the default style of Claude's latest models, described as less verbose, more direct and grounded, and more conversational than their predecessors. A detailed summary is still available if you prompt for one. Individual models depart from the pattern, with Claude Opus 5 tending the other way on length.